Two engineers at a coworking chain disagree before launch. One says the human sign-off on deposit returns can be removed, now that their Claude agent's system prompt has Anthropic's "Payments, account numbers, and financial records" block. The other wants to keep it and run more tests.

The second engineer is right on both counts. The block is prompt text: it steers Claude's behavior but enforces nothing. Anthropic therefore advises having a person approve every call to any tool that can move money, even with the block in the prompt.

Testing matters too, because the block can alter how Claude handles ordinary work. The team should run the agent with the block on their own tasks, such as member lookups, invoice summaries and emails to members, and check the results before launch.